When a Claude Code slash command needs to be automatable in a script, or has to start fast without a prompt slowing it down, interactive questions get in the way. The same holds when the user already knows the input, or when it is a simple value like a file path, a number or a name. Anthropic's plugin-dev command-development skill directs authors to take these inputs as command arguments and not to ask for them through AskUserQuestion, the tool for prompting users with options.